A migration from a personal Claude account to a Team or Enterprise organization usually takes a few minutes. When it finishes, you're signed out on all your devices and sign back in with the same email address. The chat list can take a little while to fill in after that, but searching by chat title works right away.